**Four Kinds of Knowledge Work in Claude Cowork at Anthropic**

Anthropic's guide "How teams at Anthropic use Claude Cowork" treats four of the company's internal teams as archetypes of knowledge work. Finance represents data-heavy work, legal represents document-heavy work, sales represents relationship-heavy work, and product represents cross-functional work. By the guide's account, all four teams followed one pattern: begin with a specific pain point, build a plugin, and iterate. The guide also offers a second reading, in which each team climbed the same five adoption levels against different work.

The starting points differed by team. In finance and strategy, Anthropic says, a dashboard took weeks to build, alerts delivered raw metrics with no context, and only two or three people knew which data warehouse tables to query and how to interpret them. That team began by connecting Claude Cowork to the warehouse via MCP (Model Context Protocol) and putting ad-hoc questions to live data.

Legal began from its documents. The team pointed Claude at its real work product, meaning its memos, risk frameworks and policy documents, and had a Legal plugin within an afternoon without coding anything. That plugin is a set of markdown files telling Claude how Anthropic's legal team thinks about risk, reviews launches and structures advice.

Product managers had a context problem. Before Claude Cowork, the guide says, Claude couldn't help with strategy, roadmaps or product requirements documents (PRDs) because it lacked organizational context. Their biggest unlock was plugin stacking, which means layering several plugins in one session. They combine the productivity plugin for personal context and calendar, the data plugin for live analytics, the sales plugin for customer insights from calls and tickets, and the product plugin for PRD structure and roadmap methodology.